In a spreadsheet, the developer of a SQL-query generator lists token counts for Claude Sonnet 4.6 beside those of a newer Sonnet. Identical prompts register noticeably more tokens on the newer model, so he marks the upgrade as a cost increase.

The method produces that result by itself. The same text costs about 30% more tokens on Claude 4.7 and later models, so a per-token comparison makes the newer models look more expensive by construction.

The sound measure is cost per solved task, which also counts the failed attempts he pays for. On Anthropic's SWE-bench Pro subset at default effort, for example, Claude Sonnet 5 cost 16% less per solved task than Claude Sonnet 4.6 and scored 5 points higher. He should run both models on his own queries and compare them on cost per solved task.